Automating Claude Enterprise administration begins with deciding what a credential may touch, whether that is members, project tags, the IP allowlist, Claude Academy enrollments, plugins, connectors, Claude Tag, Claude Code managed settings, spend limits, analytics reports, or Compliance API records. Those per-API permissions are called scopes, and they are held by an Enterprise Admin API key. An organization owner is limited to Compliance API scopes, so a key spanning these areas has to come from the primary owner.